# Memo: where to host a Claude Fable 5.2 research agent that uses task budgets

**Requirement.** Our research agent runs on Claude Fable 5.2 and relies on task budgets, the beta Messages API feature that gives Claude an advisory token allowance for its whole agentic loop. We may try Claude Mythos 5.2 later, so the comparison covers that model too.

**Claude Platform on AWS.** Fable 5.2 is supported here, along with Claude Fable 5.1 and Claude Fable 5. The 11-model list also holds Claude Opus 5.6, 5.5, 5, 4.8 and 4.7, Claude Sonnet 5.6 and 5.5, and Claude Haiku 5.5. It matches the Claude API list with all Mythos models taken out, so the later Mythos trial could not use task budgets on AWS.

**Claude Models on Google Cloud.** The Anthropic managed and Google managed offerings have the same 14 models, and all three Fable versions are among them. That list is the Claude API list minus Claude Mythos Preview, so Mythos 5.2 is included.

**Microsoft Foundry.** The answer turns on hosting. Foundry hosted on Anthropic shares the 14-model list with the two Google Cloud offerings, which covers both Fable 5.2 and Mythos 5.2. Foundry hosted on Azure lists only six models for task budgets, and none is a Fable or Mythos model.

**Recommendation.** Rule out Foundry hosted on Azure. AWS meets today's need only. The Claude API, either Google Cloud offering, or Foundry hosted on Anthropic meets both today's need and the Mythos trial. Task budgets are beta on every one of these options.